**Verdicts that don't match any action**

In Claude Desktop's Auto mode on an LLM gateway, the provider can return its verdicts (its decisions on Claude's actions) and the session can still end up without one. This happens when the IDs attached to the verdicts match no action in the response. The gateway must hand back the `id` of every `tool_use` content block exactly as the provider sent it. In the diagnostic report, this mismatch shows up as a `no_verdict` line whose reason is `other_tool_use_ids`.